Rafael manages a catering company and has mapped forty blanks on a flat event contract. He suspects some rectangles collide or are too short for their text, and checking every pair by hand would be slow.

Step 3 of the non-fillable form workflow in FORMS.md, from the PDF skill in the research-agent demo of `anthropics/claude-agent-sdk-demos`, begins with an automated check of `fields.json`, the file listing each field's rectangles. It is run from the directory that holds FORMS.md:

```
python scripts/check_bounding_boxes.py <JSON file>
```

The script verifies that no bounding boxes intersect and that entry boxes are tall enough. When it reports errors, FORMS.md says to reanalyze the relevant fields, adjust the boxes and iterate until no errors remain. It adds a reminder that label boxes should contain text labels and entry boxes should not.